A Zoom BYOS (Bring Your Own Storage) cloud recording consists of two components kept in different places, as the Zoom plugin for Claude explains. Its metadata stays at Zoom and is managed through Zoom APIs or the web portal. Its recording files sit in the customer's S3 bucket and are managed by the customer or AWS. Zoom's Video SDK Cloud Recording APIs are the interface for managing, playing and downloading these recordings.